In `config/mcp-proxy.yaml`, the allowlist of the MCP tunnel proxy is a list of CIDRs under `upstream.allowed_ips`. It names the ranges that the proxy may dial for upstream MCP servers in an MCP tunnel on Claude Platform, which is in research preview. The first three lines here repeat the RFC1918 default, which the list would otherwise replace, and the fourth adds loopback for local testing only:

```yaml
upstream:
  allowed_ips:
    - 10.0.0.0/8
    - 172.16.0.0/12
    - 192.168.0.0/16
    - 127.0.0.0/8       # loopback, for local testing only
```